**Federation issuer for a Microsoft Entra tenant**

A federation issuer is the record that registers a token issuer with Anthropic for Workload Identity Federation to the Claude API. For Microsoft Entra ID it uses discovery mode, because Entra publishes an OIDC discovery document at the tenant-specific issuer URL. Every Entra tenant that you federate gets an issuer record of its own. This example suits Entra Workload Identity on Azure Kubernetes Service (AKS) with v2.0 tokens:

```json
{
  "name": "azure-prod-tenant",
  "issuer_url": "https://login.microsoftonline.com/<TENANT_ID>/v2.0",
  "jwks": { "type": "discovery" },
  "max_jwt_lifetime_seconds": 7500
}
```